`extract_fields`, the Python helper that makes one Claude call per piece of content in the Claude Cookbook guide "Content policy enforcement with Claude", must run again when a new ruleset version adds a derived (model-judged) field. Earlier extractions do not contain the new judgment. Pass the new version's derived fields, then evaluate its rules against the refreshed result.

```python
fields_v2 = extract_fields(submission, schema, active_v2["derived_fields"], image_path=img_path)
context = {"country": "US", "state": "NJ", "channel": "display", "advertiser_tier": "managed"}
print(evaluate(active_v2["rules"], fields_v2, context).explain())
```